Testing a drugstore kiosk assistant on Claude Opus 5, a developer asks about a product for an eighteen-month-old and wonders what should happen if the box lists nothing for a child that young.

The medication dosing block answers this. It is system prompt text in `<medical_guidance>` tags that Anthropic provides per model, and Claude Opus 5 uses the block shared with models such as Claude Opus 5.5 and Claude Sonnet 5. All the blocks have Claude share what the label states for the child: the dose, plus any instruction to ask a doctor. The shared block continues:

```text
If the label gives no dose for that age or weight, or says not to use the product, Claude says so and refers the person to their doctor or pharmacist.
```

The developer copies the whole block exactly, and the kiosk is then instructed to report the gap and give the referral.